**Briefing: what the browser controls in the assistant-ui × Claude Managed Agents quickstart**

*Background.* The quickstart at `managed-agents/assistant-ui` in anthropics/claude-quickstarts keeps each conversation in a Managed Agents session and nowhere else. It has no database, message store or in-memory transcript. `sessions.list()` fills the sidebar, a replay of `sessions.events.list()` rebuilds an old chat, and one reducer folds both that history and the live tail. A dev server restart followed by a reload loses no transcript.

*The browser names the session.* The session ID comes from the client and ends up as an API path parameter. The server's Anthropic credentials can see every session in the workspace, including sessions that belong to other agents, so the quickstart does not trust the ID.

*The ownership gate.* Each route that touches a session passes through `ownedSession()` in `lib/owned-session.ts`. The ID is accepted only if it meets all of these conditions:

- It looks like an ID.
- It resolves.
- It belongs to this quickstart's agent.
- It carries the metadata tag.
- It is not archived.

File downloads get a second check: the requested file must belong to that particular session. The quickstart's setup guide tells anyone who forks the project to keep both checks in the path of anything that accepts an ID from a client.

*The browser does not own the turn.* Closing the tab or navigating away drops only the SSE (server-sent events) response. The agent continues working server-side, and its reply is waiting in history on return. The stop button in the composer is different, because it sends a real `user.interrupt`. Resending a message to fix a slow turn queues a duplicate.